**Where examples go in a Claude prompt**

Examples, meaning sample messages paired with the replies you want, fit well between your instructions and the new message that Claude should answer. A prompt on Claude Platform that drafts replies to coffee reviews shows the order. It opens with a description of the style to use, continues with example reviews and the replies posted for them, and ends with the new review that needs an answer.